Removing an organization invite with the Anthropic Go SDK requires only a context and the invite's ID. No params struct is passed, which is also true when fetching an invite with `Invites.Get`. The request is DELETE /v1/organizations/invites/{invite_id}, and the value that comes back is an `*anthropic.BetaOrganizationInviteDeleteResponse`. The beta method that does this is `client.Beta.Organization.Invites.Delete`. In the call below, `client` is the SDK client, `ctx` is a `context.Context` and `inviteID` is a string.

```go
resp, err := client.Beta.Organization.Invites.Delete(ctx, inviteID)
// resp is *anthropic.BetaOrganizationInviteDeleteResponse
```